`TaskCanceledException` is what the C# SDK throws when the event stream of a Claude Managed Agents session (beta) stalls. The stream can also end, or throw, before the agent's turn is over. In each case the client should reconnect to the same session, and it must not send the user message again. A loop can detect an early end with a flag that it sets when the turn finishes:

```csharp
if (!done) throw new IOException("The stream ended before the turn did; reconnect.");
```